The example `ListToolsResult` in the Model Context Protocol (MCP) 2026-07-28 schema shows what a server returns for `tools/list`. It lists one tool, `get_weather`, which requires a `location` string. It also includes a pagination token in `nextCursor` and two cache hints: a lifetime of 300000 milliseconds in `ttlMs` and a `cacheScope` of `"public"`.

```json
{
  "resultType": "complete",
  "tools": [
    {
      "name": "get_weather",
      "title": "Weather Information Provider",
      "description": "Get current weather information for a location",
      "inputSchema": {
        "type": "object",
        "properties": {
          "location": {
            "type": "string",
            "description": "City name or zip code"
          }
        },
        "required": ["location"]
      },
      "icons": [
        {
          "src": "https://example.com/weather-icon.png",
          "mimeType": "image/png",
          "sizes": ["48x48"]
        }
      ]
    }
  ],
  "nextCursor": "next-page-cursor",
  "ttlMs": 300000,
  "cacheScope": "public"
}
```